**Briefing: AI Assistants for Merchants and Suppliers in Retail**

**Context.** Anthropic describes retailers as caught in a squeeze. They operate on thin margins, their customers expect more and more, and the push to automate collides with the need to keep service quality intact. Two deployments from Anthropic's article on retail AI transformation show assistants built for businesses that a company works with.

**Shopify and its merchants.** Shopify deployed Claude to power an AI assistant called Sidekick, whose job is to translate complex merchant requests into actionable insights. The merchant asks a question in natural language. Claude then converts that question into ShopifyQL queries, work that used to demand technical expertise.

**Lotte Homeshopping and its suppliers.** According to Anthropic, Lotte Homeshopping deployed an AI assistant that gives partner suppliers 24/7 support. Its duties cover three areas: handling QA inquiries, validating documentation, and guiding partners through regulatory requirements.

**What Anthropic recommends to other retailers.** Anthropic's Enterprise AI Transformation Guide for Retail is aimed at organizations setting their 2026 priorities, and it covers three steps that it calls essential. An organization first lays its foundation through stakeholder alignment and governance. It next launches carefully selected pilots, beginning with lower-risk applications. The third step is to scale what works while building organizational capability.